So that lawyer time goes only to the inbound NDAs that need it, sales and business development (BD) staff can triage a non-disclosure agreement themselves before bringing in legal. The Commercial Legal plugin for Claude supports this with a fast sort into three ratings: GREEN, YELLOW and RED. The reference that provides this triage is the component named nda-review.